The nested schemas under `items.resource` in the `anthropic_rbac_role_permissions` data source (Anthropic Terraform provider, public beta) define read-only string identifiers for each resource kind. `connector_id` appears on three kinds, `organization_id` is a UUID, and `all_connectors` has no fields at all. The full mapping from kind to fields is:

```text
all_connectors   (no fields)
connector        connector_id
connector_scope  connector_id, scope
connector_tool   connector_id, tool_name
organization     organization_id
```